A Zoom authorization code is the `code` value that Zoom appends to the redirect URI after a user approves an app in User Authorization OAuth. The Zoom plugin's OAuth flows guide says this code expires in 5 minutes and should be exchanged immediately. The exchange is a POST to `https://zoom.us/oauth/token` with `grant_type=authorization_code`, which returns an access token and a refresh token.